**Since the Rally MCP plugin is in the Claude marketplace, I take it Anthropic still can't verify that its tools will work as intended. Is that the case?**

Yes, and the Claude marketplace listing for the Rally MCP plugin says so directly. It warns: "Only use plugins from developers you trust." The reason it gives is that Anthropic does not control which tools developers make available, and cannot verify that those tools will work as intended or that they won't change. For Rally's MCP server, this means the listed tools, such as `build_study` or `cancel_interview`, are the developer's offering, and the decision to use the plugin rests on whether you trust that developer.